A reliability engineer is piecing together what happened during one slow request by matching timestamps by hand. He also selected **Tool results** under **Telemetry content capture**, the setting that picks which content is added to telemetry, yet no tool output appears in the collector.

One Claude for Government setting addresses both problems: **Telemetry traces**, on the admin portal's **Config** page. It is in beta, off by default, and applies to all products, with Claude Desktop needing version 1.22209.0 or later. It adds traces so that the events of one request can be followed together. **Tool results** adds tool output only while traces are on. Traces carry message and tool content only for the categories selected in **Telemetry content capture**. The **Full requests and responses** category behaves differently: it can carry tool output with traces on or off.